"Hook fails silently" is an entry among the common issues in the scripts README of the plugin-dev toolkit's hook-development skill. For a Claude Code hook with this symptom, the README gives three steps. Check the exit codes, which should be 0 or 2. Ensure that errors go to stderr, using the shell redirection `>&2`. Validate the structure of the JSON output.